An `invalid address` message for an Anthropic OpenTelemetry destination has two possible meanings: the hostname doesn't exist, or the address isn't publicly routable. Other examples of failure messages are `timeout`, `connection failure`, `TLS failure`, `temporary DNS failure`, `redirect (status 301)` and `HTTP error (status 503)`. No message includes TLS details, a network address, a header value or the body of the endpoint's response. The Anthropic Terraform provider shows these messages in `delivery_health.traces.last_error` of `anthropic_beta_telemetry_destination`.